`output_format`, the structured-output parameter of the `anthropic` Python SDK, changed in two ways in 1.x. It is gone altogether from `beta.messages.create()`, `beta.messages.count_tokens()` and batch params. On the `messages.stream()`, `messages.count_tokens()` and `beta.messages.stream()` helpers it remains, but a dict value, which these helpers used to accept, now raises `TypeError`. In both groups a dict schema moves to `output_config={"format": {...}}`.